**`limit` on Plugins API list endpoints**

`limit` sets the most rows one page can hold on list endpoints of the Claude Enterprise Plugins API. Its default is 20 and its minimum is 1. The maximum varies by resource:

| List | Maximum `limit` |
| --- | --- |
| Plugins, installation settings, shares | 100 |
| Versions, marketplaces | 1,000 |

Whatever the resource, rows are ordered newest first.